# Decision Guide: What Shapes Anthropic's Response to a Government Data Request

When a government asks Anthropic for information about someone who uses its services, several questions determine the response. They are listed here by topic, not as a fixed sequence.

**Is the request legally valid?** Anthropic evaluates each government request on this point. Its general rule is to disclose user information only in accordance with valid legal process.

**Is the request overly broad or vague?** If so, Anthropic may reject it.

**Does the emergency exception apply?** Anthropic makes an exception to the legal-process requirement only on a belief with two parts, and both must be present:

1. There is an emergency that may result in imminent physical harm or death.
2. Providing the information without delay may avert that emergency.

**Is the data about an API customer or an enterprise customer?** In that case Anthropic will generally ask the requester to contact the customer in the first instance. This is a general practice rather than a guarantee for every case.

**Should the user be told?** Notice is the default: Anthropic informs users when their data is requested. It does not commit to notice when it believes it is legally prohibited from giving it, or when other rare exceptions apply. Those rare exceptions include situations where a child is at risk of harm and cases of emergency.